**CHARACTER_LIMIT, pagination and filtering in the mcp-builder checklist**

`CHARACTER_LIMIT` is the constant that large responses from a Model Context Protocol (MCP) server should check, truncating with clear messages, according to the quality checklist in the mcp-builder skill's Node/TypeScript guide. Two neighboring code quality items also deal with size: pagination is properly implemented where applicable, and filtering options are provided for potentially large result sets. The guide is in Anthropic's anthropics/skills repository and is meant for projects that already depend on v1 of `@modelcontextprotocol/sdk`.